**I used the Docker image with `pymongo` for the MongoDB Atlas notebook on Claude Managed Agents. I heard that image didn't follow the other self-hosted sandboxes to claude-quickstarts. True?**

True. The `docker/` image in the old `managed_agents/self_hosted_sandboxes` directory of anthropics/claude-cookbooks bundled `pymongo` for the MongoDB Atlas cookbook, `CMA_with_mongodb_atlas.ipynb`. That image stayed in claude-cookbooks and moved to `mongodb_on_cma/self_hosted_sandbox/`, next to the rest of that notebook's support code.

There is also a `docker/` directory in the self-hosted sandboxes of anthropics/claude-quickstarts, but it is a different image despite the shared name. The quickstart's `docker/` is the general-purpose version and does not include `pymongo`.